**Allowing or rewriting a Monitor command with a Claude Code hook**

For a hook to approve or rewrite a shell command that Claude starts with the Monitor tool, two conditions must hold. Its matcher includes Monitor (`.*` or `Bash|Monitor`) or is left out, and its `if` filter is absent or names Monitor, as `Monitor(tail *)` does under Bash command matching rules. Claude Code then passes in the Monitor call's own input and honors `allow` and `updatedInput`.

```json
{
  "hooks": {
    "PermissionRequest": [
      {
        "matcher": "Bash|Monitor",
        "hooks": [
          { "type": "command", "command": "/path/to/check-monitor.sh" }
        ]
      }
    ]
  }
}
```